The office manager of a small family law practice has been asked a simple question by the partners: if the firm adds an AI assistant to its practice software, which parts of the firm's work will it be able to reach?

For the Referent plugin in the Claude marketplace, the listing names seven areas. The plugin connects Claude to the firm's Referent workspace over MCP, the protocol that carries the connection, and it covers clients, matters, tasks, time tracking, calendar, documents, and billing. Referent, which its listing calls a "Legal AI Native CRM for law firms," is the workspace that holds those records.

The manager can report to the partners that the connection spans both case work (matters, tasks, calendar, documents) and the business side (clients, time tracking, billing).